**The LSP tool in Claude Code**

The LSP tool is a built-in Claude Code tool that supplies Claude with code intelligence from a running language server. Part of its work happens automatically: each time a file is edited, the tool reports type errors and warnings. Claude can then fix those issues without a separate build step. The tool stays inactive until a code intelligence plugin for the language is installed, and it remains inactive in cloud sessions.